**Going deeper on a dashboard alert in Cowork**

Cowork, Claude's workspace for connected tools, can expand on any dashboard alert in a daily briefing it has produced. On request, it pulls the related threads, tasks and history so you understand what is driving the number. A follow-up prompt can look like this:

```
Tell me more about the pipeline velocity drop. Pull the full thread from #sales, any related tasks, and what's been discussed about those slipping deals.
```